Kwame's print shop has dozens of open quotes, and he suspects several customers have drifted away. He has time to chase perhaps a few this week. How should he tell which ones have stalled, and which to start with?

Standing mode, the scheduled sweep of the crm-autopilot skill in Anthropic's small-business plugin, defines a quiet deal in two ways. A deal is quiet when it has had no activity in 14 or more days, or when its close date has passed and it is still open.

The skill has Claude rank quiet deals by what is at stake: value first, then how long the deal has been silent. Its reason is that an owner will act on three quiet deals and ignore a list of twenty. Kwame's largest stalled quote would come ahead of a smaller one that has been silent longer.